The hillclimb renderer, which produces `report.html` from `state.json` in Claude Platform's eval report tooling, displays the fields that it finds and hides the ones that are missing. A minimal state containing only `metrics`, `variants` and `examples` renders fine. A maximal state gets more: reps, splits, judge explanations, attachments and confidence intervals (CIs) all appear in the report when the state includes them.